Product Pricing for Etsy, a plugin in the Claude marketplace, lets a seller check two things that affect the profit on an Etsy order: free shipping and Offsite Ads. It also offers a second way of working. The seller can connect their Etsy shop, and the plugin can then use the prices of the seller's own listings.